**`GET /v1/compliance/apps/sessions/remote` with and without a project filter**

`GET /v1/compliance/apps/sessions/remote` lists remote sessions in the Claude Compliance API for Claude Enterprise. For projects in the new projects experience, its coverage depends on the `project_ids[]` filter:

| Sessions | No filter | With `project_ids[]` |
| --- | --- | --- |
| Started before the API covered these projects for your organization | Left out | Listed |
| Claude Code scheduled task runs with their own session | Left out | Can be listed if started on or after November 24, 2026 |

One limit applies to both columns: any project session that started before November 13, 2026 can be absent.